A sports-league app's developer wants a list of team projects and gets a 403. A coworker retries with a different secret and gets a 400. They suspect an outage and start adding retry logic.

Retries won't help, since both responses come from configuration. Their Claude Console organization is linked under a Claude Enterprise parent and uses Enterprise Frontier Safeguards (EFS), while the parent has the Compliance API off. In that state, Compliance API endpoints for users, groups, roles, chats, files and projects all fail, and the status code says why.

A 403 means the caller used a Console Admin API key (`sk-ant-admin01-`), which cannot carry the scopes, or permissions, those endpoints need. A 400 reading "Compliance API not enabled" means the key has the right scopes, and the parent's setting is the obstacle. Swapping keys only changes which error appears.